Giving a Claude Managed Agents agent a standing role, such as senior code reviewer, happens when the agent is created. In Python, the role text goes into the `system` argument of the beta method `client.beta.agents.create`. An agent that needs both built-in tools and custom ones does not need two lists, because a single `tools` list accepts `agent_toolset_20260401` together with entries of type `custom`.

```python
agent = client.beta.agents.create(
    name="Code Reviewer",
    model="claude-opus-5-6",
    system="You are a senior code reviewer.",
    tools=[...],  # agent_toolset_20260401 entry plus custom tool entries
)
```